Tier 3 (Experimental) is the Model Context Protocol (MCP) SDK tier without minimum thresholds. A Tier 3 SDK has no minimum conformance test pass rate and makes no timeline commitment for new protocol features. It has no requirement for issue triage or for critical bug resolution, and there is no minimum for its documentation. A stable release, a dependency policy and a roadmap are all not required at this tier.